When a live support agent quotes the wrong price, the operations manager responsible for it asks how long a repair should take. Delight.ai offers one benchmark. Errors such as wrong pricing or incorrect legal language demand an immediate fix, said Clara Park of Sendbird's AI/ML team, yet fixing, testing, and deploying used to take her team about a week. After Claude Code, it takes "just one or two days max."

She traced the lost week mostly to manual work. Every AI engineer kept a personal Python notebook for generating test conversations and labeling them, which she called inefficient. The time dropped once the team integrated everything into one tool that all the engineers use. Now, if they see a production conversation with issues, they can fix it directly.